**Q: Do I have to set a working folder in Claude Cowork to get a voice profile? And what if I'd rather not hook up my mailbox?**

The working folder is optional for the "Write in my voice" workflow, because it runs almost entirely through connectors, the links you add for each tool that Claude should use. If you'd rather not connect mail, the folder becomes your alternative: export some writing samples, such as sent emails and docs you're proud of, and point Claude at that folder instead. A folder like `Personal / Writing-Samples`, selected in Cowork's chat bar, does the job. On either route, create a project so the profile and your later corrections stay attached.